**Using the Anthropic-operated Claude API with Google Cloud billing**

An organization may want the Claude API run by Anthropic while the charges arrive through Google Cloud. The service that fits this description is named Claude Models on Google Cloud (Anthropic managed). Subscribers can point Claude Desktop on 3P, meaning Claude Desktop set up for third-party inference, at a Claude workspace of theirs, so the desktop app works against the Anthropic-operated API that is billed through Google Cloud.